**How to Connect Claude to Taokeh and Start Asking About the Books**

These steps cover the Taokeh connector from the Claude marketplace, which gives Claude access to a company kept in the Taokeh accounting software.

1. **Have a Taokeh account.** The connector requires one, and Taokeh's site is taokeh.my. The connector is an add-on priced at RM29/month, and the 14-day free trial includes it.

2. **Add the connector and sign in.** The listing has an "Add to Claude" link, and sign-in uses OAuth.

3. **Read the consent screen.** Before anything is granted, this screen names the company and the access that you are giving. Check the company name, because each connection is bound to that one company.

4. **Ask your first questions.** You can ask Claude about the profit and loss for any period, or about payroll, expenses, stock, cash, sales, and who owes you money. The Taokeh listing says that these figures come straight from the ledger.

5. **Learn the tool names.** A tool is a named operation that the connector makes available to Claude. Apart from the tools that create drafts, the connector's list includes these twelve:
   - `ap_aging` and `ar_aging`
   - `asset_register` and `balance_sheet`
   - `bank_reconciliation_report`, `bank_reconciliation_status` and `bank_review_queue`
   - `business_snapshot`
   - `cash_forecast` and `cash_position`
   - `channel_summary` and `counter_day`